`inferenceModelPricing` entries in Claude Desktop managed configuration gained two fields in v20.24353.0 (2027-01-05): `cacheWrite1hPerMtok`, the rate for 1-hour cache writes, and `longPrompt`, the rates for long prompts. In the same release, the highest accepted value of `inferenceModelPricingMultiplier` rose from 1 to 10. Older versions of Claude Desktop ignore a multiplier above 1, and such a value can make them block WSL (Windows Subsystem for Linux) sessions.